**Decision guide: arguments for `anthropic_beta_claude_tag_slack_workspaces`**

This data source of the Anthropic Terraform provider (public beta) lists the Slack workspaces set up in Claude Tag. Three questions settle how to use `include_inherited`, `max_items` and `betas`.

**Is the goal to see stored values or effective values?**

- To check what each workspace has saved for itself, omit `include_inherited` or set it to `false`. The `settings` attribute then contains what the workspace itself stores.
- To check what is in force, set `include_inherited = true`. Now `settings` reflects what applies in each workspace after the organization's Slack defaults are taken into account, and every member of the `sources` attribute names the level that a value comes from.

**Should the whole list be fetched?**

- For a complete inventory, leave `max_items` unset. A value of 0 has the same effect and fetches all items.
- For a capped read, give `max_items` the largest number of items to fetch.

**Does the request need more beta values?**

- If only the Claude Tag beta is needed, skip `betas`. The value `experimental-claude-tag-2026-10-21` goes into the `anthropic-beta` header on every request from this data source.
- If a value is already in the provider's `betas`, it is sent as well and need not be repeated.
- If another value is needed for this data source, list it in `betas`, a list of strings. Those entries are added to the other two sets and replace neither.

A configuration that wants effective settings for at most ten workspaces, with no extra beta values, looks like this:

```hcl
data "anthropic_beta_claude_tag_slack_workspaces" "sample" {
  include_inherited = true
  max_items         = 10
}
```